`commonroom_query_analytics` is the tool that supplies answers for the manager-report skill in the Common Room plugin, a skill that shows sales managers how their team uses Common Room. The tool does its totalling on the server, so a single call comes back as a small table. The skill's instruction to Claude is explicit: "Never page through action rows to count things yourself."